**Q: My plan for the Agent SDK workshop breakout is to rewrite the prompt, add three sub-agents and drop a couple of tools, then see how it does. Good approach?**

Change one thing per run instead. The cycle that Anthropic's Agent SDK workshop recommends for breakouts goes like this:

1. Read your breakout's README to understand the scenario and the mock data.
2. Run with the starting config to see the baseline.
3. Change one thing in `config.py`, the file with your component picks and system prompt: add a sub-agent, tweak the prompt or remove a tool category.
4. Re-run and check whether the result got better or worse.
5. Repeat.

Most of your time should go to steps 3 and 4. Your planned edits can each be a separate round.